**Q: I set up API tracing for the Claude API and expected it to cover everything, yet there's no span for my custom tools or the tool runner. What's missing?**

SDK tracing. Those OpenTelemetry spans don't come from the Claude API; the Anthropic SDK emits them inside your application. Three kinds are involved: `anthropic.messages.tool_runner` (for the tool runner, the SDK helper that runs your tools and returns results to Claude), `anthropic.custom_tool_use` (for a run of one of your tools), and the client span of each request. None of them appears until SDK tracing is set up. Once you have both SDK tracing and API tracing, a request's SDK spans and API spans show up together in one trace.